A logistics startup added "When in doubt, respond directly" to the system prompt of its dispatch assistant on the Claude API. Lookups got faster, but dispatchers began reporting weaker answers when a route involved several stops and time windows.

The assistant uses adaptive thinking, in which Claude weighs each request and decides whether reasoning would improve the answer. Asking Claude to think less can lower quality on tasks that need reasoning, and a system prompt line applies to every turn, hard ones included. On Claude Sonnet 5.6, for example, requesting a direct answer can cause mistakes in multistep calculations.

The team can remove the global line and steer single turns instead, ending only simple messages with `Answer directly without deliberating.` They should then run the same requests with and without the change, comparing answer quality as well as latency.